**Reviewing a pull request that attaches `AnthropicSelfHostedEnvironmentAccess` to a role for Claude Platform on AWS. Is that a real policy name or something my colleague made up?**

It's real. `AnthropicSelfHostedEnvironmentAccess` is one of five managed IAM policies that AWS provides for Claude Platform on AWS, the Anthropic-operated offering that you reach through an AWS account. The full set is:

- `AnthropicSelfHostedEnvironmentAccess`
- `AnthropicInferenceAccess`
- `AnthropicFullAccess`
- `AnthropicLimitedAccess`
- `AnthropicReadOnlyAccess`

Each one targets a common access pattern. While reviewing, remember that any principal calling the API also needs `sts:GetWebIdentityToken` and `sts:TagGetWebIdentityToken`. The last three policies in the list include both actions, so if the role holds none of them and has no administrator access, confirm that it gets those two permissions.